An author whose pull request keeps getting evicted from the merge queue during a period of heavy merging may be advised to try again when things are quieter. The reasoning is that the PR's base is racing the high merge rate, so the PR goes stale before it can land, and no infrastructure incident is involved. Anthropic's On-Call Kit names this pattern rebase churn in its fictional merge-queue triage example, and flags the correlation-table row as seen only once and unverified.